Each question to a genealogy helper app carries the same long set of family research notes, and the developer has grown tired of paying to process identical text repeatedly. She wants worked examples to study before changing any code, rather than guessing at a design.

The Claude Platform feature for this is prompt caching, which lets the Claude API resume from a specific prefix of a prompt and reduces processing time and cost for prompts with consistent elements. In the Messages API, a developer opts in with the `cache_control` field, either at the top level of the request or on individual content blocks.

For getting started, Anthropic's Claude Cookbook has a prompt caching recipe that provides detailed examples and best practices. Its address is https://platform.claude.com/cookbook/misc-prompt-caching.